Among forty sessions of a construction firm's bid-drafting agent, one was paused on its own because the project went on hold. The deployment runs self-hosted Claude Managed Agents 0.14.0, and the estimator assumes the pause will carry over to 0.20.0.

It may not hold: sessions paused individually in 0.14.0 can run again after the upgrade. To keep that session stopped, pause its agent before you upgrade.

The trade-off is scope. Pausing an agent stops all of its sessions, so the other thirty-nine bids would halt along with the one on hold. The firm has to choose ahead of the maintenance window between letting the single session become able to run again and stopping the whole agent.